Listing the default background images for Zoom Rooms needs the same OAuth scope as listing the background image library's contents or getting library content. In the granular scopes reference that ships with the Zoom plugin's oauth skill (anthropics/knowledge-work-plugins), all three read calls are paired with one scope, `zoom_rooms:read:background_library_content:admin`.